**Troubleshooting: zero scores and missing tasks in the Claude Cookbook tool evaluation notebook**

These entries apply to the Python notebook "Tool evaluation" (Claude Cookbook, September 10, 2025, model `claude-sonnet-4-6`), in which agents run tasks from an XML file to test tool definitions.

**A correct-looking answer scores 0.** The score is `int(response == task["response"])`, so any difference between the two strings counts as a miss. Compare `expected` and `actual` in the dictionary that `evaluate_single_task` returns, looking for extra words, different capitalization or different number formatting.

**`actual`, `summary` or `feedback` is `None`.** The system prompt, `EVALUATION_PROMPT`, requires the agent to use its tools and to wrap its output in `<summary>`, `<feedback>` and `<response>` tags, the response last. The helper that reads those tags gives `None` when it finds no match:

```python
def _extract_xml_content(text, tag):
    pattern = rf"<{tag}>(.*?)</{tag}>"
    matches = re.findall(pattern, text, re.DOTALL)
    return matches[-1].strip() if matches else None
```

**The wrong tagged text was scored.** When a tag occurs more than once in the agent's text, `matches[-1]` keeps the last occurrence. The `re.DOTALL` flag lets a match span several lines, and `strip()` removes surrounding whitespace.

**Fewer tasks load than the file contains.** `parse_evaluation_file` gathers `<task>` elements through `root.findall(".//task")` and retains only those with both a `<prompt>` and a `<response>` child. Add the missing child to any task that was dropped.

**No tasks load at all.** On a parsing failure the function returns `[]` after printing a line that begins `Error parsing evaluation file`. Read that line for the cause. The parser is `xml.etree.ElementTree`, used here on a trusted local file.